Claude Haiku 4.5 is listed at $0.50 / MTok for input and $2.50 / MTok for output on the Message Batches API, the Claude API's asynchronous bulk-processing option (MTok is one million tokens). That exceeds both batch tiers of Claude Haiku 5.5, which charges $0.05 input and $0.25 output per MTok for prompts up to 100,000 tokens, and $0.25 input and $1.25 output per MTok for prompts over 100,000 tokens.